**Q: We blew past a due date in the regulatory-legal gap tracker. What does Claude do next, and is a missed comment window treated differently?**

For a compliance gap whose due date has passed, the gap-surfacer skill in Anthropic's claude-for-legal repository tells Claude to flag it as overdue in the report and preview a Slack DM, which waits for your confirmation. The skill separately bars the Overdue label when the rule's status is unverified. A `comment-decision` item whose deadline passed with no comment filed is also flagged overdue with a previewed DM, and there is one more step. Claude asks the owner to update the item, with a note, to `risk-accepted` for a deliberate decision not to comment or `closed` for a comment that was filed.